Two developers of a community-garden plot allocator disagree about how to run tools on the Claude API with thinking turned on. One wants a hand-written loop, and the other wants less bookkeeping around Claude's reasoning.

The tool runner serves the second wish: it sends the `thinking` and `redacted_thinking` blocks back with the tool results for you. These blocks carry the reasoning from Claude's earlier response.

A hand-written loop takes on that duty itself. Whenever it returns a tool result, it must include the whole assistant message, with every `thinking` and `redacted_thinking` block in its original order. The reason is that a tool result doesn't start a new answer. Claude is continuing the same response, so it needs the reasoning that led it to call the tool. Editing, reordering, or dropping some blocks of a run returns a 400 error.